# Code review: a Claude Code setup script for Linux workstations

An enterprise admin submitted this script for a team that uses API billing and has `sandbox.enabled: true` in its settings.

```bash
export CLAUDE_CODE_PLUGIN_SEED_DIR="/opt/seed-core;/opt/seed-team"
export ANTHROPIC_CUSTOM_MODEL_OPTION="$CUSTOM_ENTRY"
claude auth login
```

**Line 1, wrong delimiter.** Several seed directories are permitted, because Claude Code 2.1.79 (March 18, 2026) extended `CLAUDE_CODE_PLUGIN_SEED_DIR` to accept them. The separator follows the platform, though: `;` belongs to Windows, and Unix uses `:`.

**Line 2, consider a label.** This variable, added in 2.1.78 (March 17, 2026), puts a custom entry in the `/model` picker. Companion variables suffixed `_NAME` and `_DESCRIPTION` are optional and set the display text.

**Line 3, add a flag.** For Anthropic Console (API billing) authentication, 2.1.79 added `--console`.

```bash
export CLAUDE_CODE_PLUGIN_SEED_DIR="/opt/seed-core:/opt/seed-team"
export ANTHROPIC_CUSTOM_MODEL_OPTION="$CUSTOM_ENTRY"
export ANTHROPIC_CUSTOM_MODEL_OPTION_NAME="Team model"
export ANTHROPIC_CUSTOM_MODEL_OPTION_DESCRIPTION="Entry for the platform team"
claude auth login --console
```

**Missing: a minimum version.** Please require 2.1.79 or later, which also covers a security fix from 2.1.78. Before that fix, a machine with the sandbox enabled but lacking its dependencies had the sandbox disabled with no notice. The fix added a visible warning at startup.

**Question for the admin.** Version 2.1.76 (March 14, 2026) introduced a session quality survey, and enterprise admins can configure its sample rate through the `feedbackSurveyRate` setting. Has a rate been chosen for this rollout?